Half an afternoon has gone into a search. The author of a subtitle-timing utility has an agent whose shell commands run on her own render box, and she is convinced that this arrangement must need a second opt-in string on top of the one she already sends.

She can stop looking. Her render box runs a prebuilt self-hosted worker for Claude Managed Agents, meaning the `ant` CLI worker or an SDK worker in Python, TypeScript or Go that picks up sessions and executes tool calls locally. The list of required beta headers for these workers has a single entry:

```
managed-agents-2026-04-01
```

No separate worker-specific header is listed as required. A beta header opens up features that are not yet in the standard API, and this one is required wherever the workers are offered in beta: the Claude API and Claude Platform on AWS, on all models.